Auth server errors or DCR errors while connecting Claude Code to Asana are resolved by passing credentials registered in advance, namely a `--client-id` and a `--client-secret`, to `claude mcp add`. Each person obtains these by creating their own Asana OAuth app, since a zero-config connection is unavailable. The Asana plugin README traces this requirement to one limitation: Asana's V2 MCP server lacks support for Dynamic Client Registration, abbreviated DCR.